**`not_connected` vs `disconnected`: what's the difference when I'm debugging a 403 `user_profile_billing_not_authorized`?**

Both are connection statuses in Claude Platform OAuth linked billing (beta). `not_connected` means the customer hasn't linked through this app. Links are per app, so a profile linked only through another of your apps, a separate test app for example, isn't linked to this one.

`disconnected` means the connection has ended. The status's `last_revoked_reason.type` gives the reason, and the profile shows as **Unlinked** on your User profiles page.

In either state you can't bill the customer. Until they link through this app, or link again, a request can bill only you, with `bill_to: "self"` in `billing_policy`.